**Listing the available helpers and relying on a default**

Ravi's editor plugin has a menu of specialist helper agents that he typed in by hand, and the menu goes stale whenever a colleague adds one. His validation code also rejects any delegation request that names no specialist. The plugin is built on the Claude Agent SDK for TypeScript.

Version 0.2.63 of the SDK added the `supportedAgents()` method to the Query interface to view available subagents, the helper agents that can take on tasks. Ravi can fill his menu from that method and delete the hand-written list.

His validation needs a change as well. Version 0.2.70 made `AgentToolInput.subagent_type` optional, and when it is omitted the call defaults to the `general-purpose` agent. On 0.2.70 and later, a missing `subagent_type` is valid input, and his code should read it as `general-purpose`.